**I've got my tasks listed for "Mapping Your Current AI Use". Am I supposed to write a proper evaluation of how the AI did on each one?**

Nothing that heavy. In this exercise from Claude Academy's AI Capabilities and Limitations course, each task gets a single line answering one question: did the AI's output land on the first try, or did you have to rework it before it was usable?

The course tells you not to overthink it, and a quick gut check is fine. For a task like "drafted a client email explaining a project delay", your note could be as short as "usable right away" or "needed rework before I could send it". Do that for each of your 4–6 tasks and move on.